`clientId` is a string attribute of `inferenceIdpOidc`, the object that defines the OpenID Connect identity provider for Claude Desktop on 3P (since version 2.7032.0, used when `inferenceCredentialKind` is `external-idp`). It holds the OAuth client ID of the desktop app registration at the identity provider. That registration is a public client that uses PKCE (Proof Key for Code Exchange). Of the object's 12 child attributes, `clientId` is the only one marked required, although the object also needs either `issuer` or the pair `authorizationUrl` and `tokenUrl`.